The depth-versus-throughput check is the first step in the fictional example merge-queue reference in Anthropic's On-Call Kit (anthropics/oncall-kit). According to that reference, growing queue depth with normal throughput is an arrival wave, while growing depth with falling throughput is a real stall. Its example query compares depth and merges per hour over the last 6 hours against the previous day:

```
(query: {{metrics}} → mq.depth, mq.merges_per_hour, last 6h vs yesterday)
```

`{{metrics}}` is a placeholder for a capability, the team's metrics tool, rather than a named vendor.